**Q: Should I use `for _ in range(3)` around my Claude tool calls, or is there a formula for how many rounds a task takes?**

There's no formula, and your code doesn't need one. The number of passes through an agentic loop (the cycle of running requested tools and returning their results) depends on how Claude chooses to split up the work. In Anthropic's tool-using agent tutorial, `claude-opus-5-6` is asked to schedule a weekly standup for four Mondays, and the loop might run once or several times for that job.

Let the response drive the repetition instead of a count fixed in advance. In Python, `while response.stop_reason == "tool_use":` repeats as long as Claude is still asking for tools, so the same code covers a single pass and a longer sequence.